At least 30 pages and at least 10,000 words are required of the Word (DOCX) equity research report that closes out the initiating-coverage workflow, and the stated ranges extend to 50 pages and 15,000 words. Alongside the text, the document needs between 25 and 35 embedded PNG/JPG charts and between 12 and 20 financial tables, at a density of 60-80% coverage of the page. These specifications belong to Task 5 (Report Assembly) of the initiating-coverage skill, found in the equity-research plugin within Anthropic's anthropics/financial-services repository on GitHub.